**Query labels in Anthropic's Claude Tag deployment**

Claude Tag, as deployed for data analytics in Slack at Anthropic, carries labels on every warehouse query. The labels identify three things: the surface, the conversation, and the requesting user, with the user included where Slack provides it. Anthropic's data team noted in its August 13, 2026 article that the labels enforce nothing at query time. Their value comes afterward, in cost attribution and audit trails.